An urban-transit consultancy is trialing Claude Fable 5.2 and Claude Opus 5.6 side by side for route-redesign studies. The developer looks for a way to rein in how much each one reasons and what each request costs.

On both models adaptive thinking is always on, so the main control is the effort parameter, set with `output_config.effort` in the Messages API. Each model supports all five levels: `low`, `medium`, `high`, `xhigh` and `max`.

Their starting points differ. Claude Fable 5.2, meant for demanding reasoning and long-horizon agentic work, defaults to `high`. Claude Opus 5.6, meant for long-running agentic coding and knowledge work, defaults to `medium`. A trial that leaves effort unset therefore runs the two models at different levels, so the developer should state the level on each request to know what is being compared.